Omar used to facilitate a discussion-focused Model Context Protocol (MCP) group and now leads a working group, where two proposals have stalled. Running meetings and publishing notes no longer seems to cover the job.

A working group Lead carries duties beyond those every Lead and Facilitator shares. These include:

- driving the group's proposals through the Specification Enhancement Proposal (SEP) process to resolution
- escalating blocked decisions to Core Maintainers with clear context
- keeping the group's roadmap, which is the charter's Active Work Items, current and feeding it into the project roadmap
- regularly checking the group's general direction with one or more Core Maintainers
- posting the quarterly update

For the stalled proposals, Omar must drive each toward resolution. Where a decision is blocked, he escalates it to Core Maintainers with clear context.